A developer checking whether a Claude model's requests can be traced should look for its ID here. The Haiku models are `claude-haiku-4-5-20251001` and `claude-haiku-5-5`. Sonnet covers `claude-sonnet-4-6`, `claude-sonnet-5`, `claude-sonnet-5-5`, and `claude-sonnet-5-6`. Opus covers `claude-opus-4-5-20251101`, `claude-opus-4-6`, `claude-opus-4-7`, `claude-opus-4-8`, `claude-opus-5`, `claude-opus-5-5`, and `claude-opus-5-6`. Mythos covers `claude-mythos-preview`, `claude-mythos-5`, `claude-mythos-5-1`, and `claude-mythos-5-2`. Fable covers `claude-fable-5`, `claude-fable-5-1`, and `claude-fable-5-2`. All of these are supported by OpenTelemetry tracing on Claude Platform.